An ordinary user message is what ends an over-budget task in this Claude Messages API pattern: "Please wrap up your current work and summarize the final state." A Python client adds it when `n_compactions * TRIGGER_THRESHOLD >= TOTAL_TOKEN_BUDGET`, meaning summary count times trigger size has reached the application's limit. Beforehand, it runs `n_compactions += 1` and appends `response.content` as the assistant turn. These steps run when threshold compaction (`compact_20260112`, beta `compact-2026-01-12`) pauses via `pause_after_compaction` and `response.stop_reason` is `"compaction"`. A summary blocked by safeguards pauses with `refusal` instead, which that check overlooks.